**What do I type into the Asana connect form?**

*I'm about to add Asana to Claude Tag and want everything ready beforehand. Which values will the form ask for, and do I need to look up an Asana URL?*

The Claude Tag connect form for Asana has two fields:

| Field | What goes in it |
| :- | :- |
| Claude's personal access token | The personal access token you created in Asana |
| Allowed websites | `app.asana.com`, which is preset |

So the only value you need to bring is the token, created from a dedicated Asana seat for Claude. You don't have to hunt down the URL, because the form fills in `app.asana.com` for you.